Two database tables are on the whiteboard at a solar-panel installer. One is for log records about the websites configured for Claude in Slack, and the other is for records about where Claude's stored logins get sent. The developer expects to design separate columns for each.

One set of columns is enough. In the Activity Feed for Claude Tag, a proxy rule is either a domain entry or the hosts and paths that get a Bundle credential. A credential's rule events have the same fields as a domain entry's: `hosts`, `ports`, `methods`, `hosts_truncated`, `ports_truncated`, `path_pattern_count` and `action`. Both kinds arrive as `ccr_agent_proxy_rule_created` and `ccr_agent_proxy_rule_updated`.

No rule event holds a secret or the text of a path prefix or pattern, so the table needs no column for those. Events are recorded while the Compliance API is on. The Claude Tag API is in beta for Claude Enterprise organizations only.